A workshop facilitator asks her freelance developer to let an AI tool work with the sketch boards her groups draw in Zoom. The developer has a list of permissions for meetings and recordings but sees nothing in it about boards.

The boards belong to a different surface, Zoom's Whiteboard MCP server, where MCP means Model Context Protocol. Zoom's hosted MCP surfaces advertise the OAuth scopes (named permissions) they support through OAuth protected-resource metadata. The zoom-mcp skill in the Zoom plugin for Claude, kept in the anthropics/knowledge-work-plugins repository, reports that the Whiteboard MCP metadata currently exposes three scopes:

- `whiteboard:write:whiteboard`
- `whiteboard:read:list_whiteboards`
- `whiteboard:read:whiteboard`

One name contains `write` and two contain `read`. All three start with `whiteboard`, and none of them appears among the seven scopes that the Zoom MCP server's own metadata currently exposes.